When Claude Code runs through a gateway proxy, two separate jobs need credentials. One job is proving to the gateway who a developer is and attributing usage to that person. That falls to a per-person credential that comes from the gateway or from a company sign-in, known as the developer credential. The other job is calling the organization's account at the model provider. The gateway does this with a credential that it holds, known as the provider credential.